**Q: Our code relies on a 400 to tell us when the prompt plus `max_tokens` is too big for the context window. That's how Claude Opus 4.1 behaves. Same on Claude Opus 5.6?**

No, that check won't fire the same way. Claude Opus 4.1 returns a 400 error when input plus `max_tokens` is larger than the context window, unless you send the `model-context-window-exceeded-2025-08-26` beta header. Claude Opus 5.6 accepts the request provided that the input fits, even if adding `max_tokens` goes past the window.

The signal moves from the error to the response. If the output fills the window, Claude Opus 5.6 stops with the stop reason `model_context_window_exceeded`, so check `stop_reason` for that value. In Java and PHP the limit parameter is `maxTokens`, and in C# and Go it's `MaxTokens`.